The verifier agent in Anthropic's guide "Using LLMs to secure source code" (May 27, 2026) is the agent that checks whether a reported vulnerability is really exploitable. Anthropic recommends keeping it independent of the discovery agent that found the bug, running it in a fresh container with no shared filesystem or conversation history. It should receive only two things: the proof of concept or written finding, and the codebase. With those it can look for mitigations the finder missed, such as upstream validation, auth gates, type constraints or unreachable code. A verifier that sees the finder's reasoning may simply agree rather than test the claim.